`error.details.error_code` is the place in the response body where the Claude API's beta Get Bundle Plugins endpoint puts its specific error code. The endpoint lists the Plugins a Claude Tag Bundle holds, and when it fails with one of its own errors, the code is the value of that field. For instance, a response with HTTP status 403 can have `api_key_scope_missing` as its `error.details.error_code`.